The `platform_clearance_workspace_grant_request_cleared` activity, returned by `GET /v1/compliance/activities` in the Claude Compliance API, records the removal of a workspace's clearance grant request. Two fields describe what was removed: `grant_type` is a string holding the clearance grant type, and `workspace_id` is a string holding the tagged ID of the workspace. The activity also has an `actor`, along with the optional common fields `id`, `created_at`, `organization_id` and `organization_uuid`.